**Running a finished single-run task again**

A Claude Code cloud scheduled task set to run just once switches itself off afterward and appears as **Completed** on the web. Getting another run out of it means giving it a fresh date and time, entered in your local zone, and saving the change in its edit dialog on the web. The option to select there has one of two labels depending on the dialog you see: **One-time** or **Once**. Cloud scheduled tasks were formerly known as routines and are in research preview.